**`execution_identity` is required on Amazon Bedrock**

`execution_identity` is a required body field of the beta Create Agent endpoint (`POST /anthropic/v1/agents`) for Claude Managed Agents on Amazon Bedrock. It is an object that names an IAM role:

```json
{"type": "aws_role", "role_arn": "<role ARN>"}
```

Amazon Bedrock answers with a 400 error when the request names no role or an empty one. Sending a role is possible only for a caller that signs in as an IAM role, which means that no other kind of caller can create an agent.